Thabo, an administrator at an architecture firm, tries to switch off a Claude API key and gets an HTTP 403 back. He hesitates to run the command a second time in case repeating it does damage.

He should look at `error.details.error_code` in the response body from the Claude API's Disable API Key endpoint. If it reads `api_key_requester_unconfirmed`, the API could not confirm that the request came from his organization, and so it refused a change to an API key. With this code, sending the same request again is safe, so Thabo can simply retry. If the error keeps coming back, the next step is to contact Anthropic support and give them the `request_id` from the response, which makes that value worth saving.